For months, a university lab's systems administrator has copied a Claude Code policy file onto each researcher's workstation. After she also enters a few settings in the organization's admin console, most rules from the file seem to stop mattering in the Code tab of Claude Desktop.

This is the default behavior for local sessions, which run on the user's own machine. A managed settings file deployed to disk applies to them. Managed settings pushed remotely through the admin console also reach local sessions on Anthropic's API when the session authenticates with an eligible login, and Claude Code then by default ignores most of the file on disk.

So once the console delivers settings to those sessions, she can't assume the file is still in force. The rules she wants applied to researchers signed in that way belong in the admin console, which Team and Enterprise organizations can use.